**Q: Fast mode on Claude Sonnet 5.6: supported or not? I'm getting a 400.**

Support is decided per platform. For Claude Sonnet 5.6, and equally for Claude Opus 5.6, a request carrying this field returns a 400 unless the Fast Mode page lists it for the platform you are calling:

```json
{"speed": "fast"}
```

Check that page for the platform your request goes to. If it isn't listed there, take `speed: "fast"` out of the request body. Resending the same payload will not help, because a 400 `invalid_request_error` from the Claude API is not a retryable error.